**Permissions and prompts for backend testing in the long-horizon coding agent demo**

Backend test verification involved changes to both permissions and instructions. On the permissions side, DynamoDB scan/query, CloudWatch logs and Lambda invoke joined the security allowlist as AWS data-plane commands, and IAM permissions for canopy-* scoped resources were added to the CDK stack under the name `AgentCoreBackendTestPolicy`. On the instructions side, the prompts gained examples for all categories of backend-verify.cjs (a script that runs shell commands and writes result artifacts), and `claude_code.py` got category-specific verification guidance in its initial and continuation messages. CLAUDE.md in Anthropic's archived riv2025-long-horizon-coding-agent-demo repository lists these changes under issue #22.